The scenario templates in the initiating-coverage skill, part of Anthropic's anthropics/financial-services repository, give each case its own distinguishing content. The bull case lists the catalysts it requires, each with expected timing. The bear case lists downside triggers, each with a likelihood percentage. The base case explains why it is the most likely scenario and states a weighted-average target. A Scenario Comparison then supplies a table of key metrics, probability-weighted outcomes, a risk/reward assessment and a discussion of path dependency.